Lucía installed many add-ons and wrote plenty of her own procedures, and now she wonders how much room they take in each conversation. She started pasting descriptions into a character counter.

Claude Code can report this itself. Skill names and descriptions are loaded into context as the skill listing, which has a character budget. Three tools help:

- `/doctor` estimates the listing's context cost and its biggest contributors.
- `/skill-doctor` finds skills worth turning off. It requires Claude Code v2.1.252 or later, isn't available in sessions that skip feature-flag fetching, and must be run in the terminal on the machine where the session is running, not over Remote Control.
- `--debug` makes the debug log visible, where Claude Code writes a warning when the listing exceeds its budget.

She begins with `/doctor`, then runs `/skill-doctor` to pick what to disable.